Figma Make users who want to work with the newest model releases can get them as soon as they become available in the product. Claude Opus 4.6, described as new in Anthropic's case study on Figma, was among the releases reachable this way. Figma provided this access by introducing an experimental models setting.